# Worked Example: Shaping an Embedded Zoom Meeting

A developer has a Zoom meeting embedded with Component View, the Zoom Meeting SDK option that renders inside a DOM element. She wants a 1280 by 720 video area, an Info button, a switch to gallery layout, and a log of who joins, leaves and speaks. The code draws on the Embed Meetings guide in the Zoom plugin for Claude, kept in Anthropic's knowledge-work-plugins repository.

Appearance is set in the `customize` object given to `client.init()`:

```javascript
await client.init({
  zoomAppRoot: document.getElementById('meetingSDKElement'),
  customize: {
    toolbar: {
      buttons: [
        { text: 'Info', className: 'info-btn', onClick: () => showInfo() }
      ]
    },
    video: {
      viewSizes: { default: { width: 1280, height: 720 } },
      popper: { disableDraggable: false }
    },
    activeStateEnabledMode: { enabled: true }
  }
});
```

Her button is one object in the `toolbar.buttons` array, carrying its label in `text`, a `className`, and an `onClick` handler. Under `video`, `viewSizes.default` holds the width and height. The guide also shows `isResizable` and a `ribbon` entry in `viewSizes`, which she leaves out. The guide labels `activeStateEnabledMode: { enabled: true }` as active speaker view.

Switching the layout takes one call, and 'speaker' and 'ribbon' are the other accepted values:

```javascript
client.changeView('gallery');
```

For the log she registers listeners with `client.on()`. The 'user-added' event signals that someone joined, 'user-removed' that someone left, and 'error' reports SDK errors. The 'active-speaker' payload includes a `userId`.

```javascript
client.on('user-added', (payload) => { console.log('User joined:', payload); });
client.on('user-removed', (payload) => { console.log('User left:', payload); });
client.on('active-speaker', (payload) => { console.log('Active speaker:', payload.userId); });
client.on('error', (payload) => { console.error('SDK Error:', payload); });
```